**Once our key is attached, everything Claude stores is under it, correct?**

*I'm about to tell my manager that our key replaces Anthropic's completely and nothing else changes. Sanity check?*

Hold off on saying that. Customer-managed encryption keys (CMEK) encrypt certain data at rest with a key from your own cloud, and the product you use determines three things:

- what your key encrypts
- what remains under Anthropic's key
- which features turn off or behave differently

So there's no single answer that spans all Claude products. Claude Platform and Claude Enterprise each have their own coverage reference. For Claude Platform, you can look up a feature or a kind of data. For Claude Enterprise, you can look up a feature and see what your users will notice.